**Q: Someone told me I must set `timeout` above 10 minutes to get rid of the Anthropic TypeScript SDK's long-request error. True?**

No, the size of the timeout doesn't matter for the check. The SDK refuses a non-streaming Messages request with an `AnthropicError` when `max_tokens` is greater than 21,333, and any `timeout` value turns that check off, whether you set it on the client or on the request:

```typescript
const client = new Anthropic({
  timeout: 20 * 60 * 1000 // milliseconds, for each attempt
});
```

The value still limits how long each attempt can take. Treat this option as the last resort. Streaming is the recommended fix, and lowering `max_tokens` to 21,333 or less also avoids the error. Set a timeout for this purpose only when you can neither stream nor lower `max_tokens`.